**Project tags in Claude Enterprise: questions and answers**

**What is Project tags?**
It is a Claude feature for marking projects, chats, and sessions with codes and then viewing spend by those codes. Each such label is called a tag.

**What is its release status, and who is it for?**
Anthropic stated in the Claude changelog that "Project tags is now generally available." That availability applies to eligible Claude Enterprise organizations.

**Where does spend by tag appear?**
An eligible organization has two routes. It can view the breakdown in organization settings, or it can get it through the API.

**Does the breakdown account for all the spend of tagged work?**
Anthropic describes it as showing most of the spend of tagged projects, chats, and sessions. The claim is about most of that spend, and it stops short of saying all.

**Can a chat or session be tagged if it is not in a project?**
Yes, if an Owner allows it. Letting people tag chats and sessions outside projects is a choice that an Owner of the organization can make.

**Who can see the tags?**
Everyone in the organization can see both the names of tags and their values. If a value is a client-matter number, for example, that number is visible to the whole organization.